**I've always treated a tool definition as just a schema. Is there more to it with Claude?**

Yes, the schema is one of three parts. Defining tools for Claude involves specifying tool schemas, writing effective descriptions, and controlling when Claude calls your tools. For a `calculate_sum` tool, that means a schema for its inputs, a description of what it does, and a decision about when Claude should call it.

If you use the SDK tool runner, which is in beta on every model, you define tools with the SDK's helpers and pass them to the runner. In the Python SDK, the `@beta_tool` decorator defines a tool with type hints and docstrings. With the async Python client, use `@beta_async_tool` instead and define the function with `async def`.